Ruben administers his company's AWS account and is tidying IAM roles. He needs to know which role a particular agent job acts under, and he assumes it must be the role attached to the sandbox the job runs in.

For Managed Agents on Amazon Bedrock (beta), the place to look is the session's `execution_identity` field, the IAM role that the session runs as:

```json
"execution_identity": {
  "type": "aws_role",
  "role_arn": "arn:aws:iam::111122223333:role/ExampleRole"
}
```

This role is not the execution role of the sandbox that `environment_id` names, so Ruben's assumption would point him at the wrong thing. The role is set when the session is created with `POST /anthropic/v1/sessions` and does not change afterward; a different role means a new session. The request field `role_arn` is the older name for `execution_identity`, and a request with both fields fails with a 400 error.